The vendor-ai-review skill in Anthropic's claude-for-legal repository includes three checks on who supplies a vendor's model and what becomes of customer data. For subprocessors/model providers, Claude asks whether the vendor uses sub-vendors for the model, whether they are disclosed and whose terms govern. For data residency, it asks where the customer's data is processed and where it goes for inference. For term and termination, it asks what happens to the data when the customer terminates and what deletion timelines apply.